`terraform state rm` is one of two ways to release a Claude Tag channel or Bundle target from Terraform without removing it. Run it before you delete the resource block. The other way is a `removed` block. With either one, the channel stays in Claude Tag or the Bundle stays attached. The channel resource's `deletion_protection` argument, which makes destroy plans fail while it's `true`, blocks neither method. The Claude Tag API is in beta and limited to Claude Enterprise organizations.